Kenji inherited a nightly job that sends insurance-quote summaries to Claude in bulk and receives them as JSON in a fixed shape. While reading the old code, he finds that every request sets `output_format` inside `params`, and he wonders whether to copy that pattern into a new pipeline.

He should not. In the beta Create a Message Batch endpoint (`POST /v1/messages/batches`) on Claude Platform, `output_format` holds a schema that specifies Claude's output format, part of the structured outputs feature. The parameter is deprecated and will be removed in a future release. Its replacement is `output_config.format`: `output_config` is the parameter that carries configuration options for the model's output, and `format` within it takes over the role of `output_format`. Kenji's new pipeline should use `output_config.format` from the start, and the inherited job should be moved over in each request's `params` before the old parameter disappears.